**`predefined_agents` and related names across SDKs**

`predefined_agents`, the list of previously created agents in a Claude Managed Agents (beta) `multiagent` block, is spelled differently depending on the SDK:

| JSON and Python | Java, PHP | C#, Go |
| --- | --- | --- |
| `predefined_agents` | `predefinedAgents` | `PredefinedAgents` |

C# and Go also capitalize the enclosing names. There `multiagent` becomes `Multiagent`, `subagents` becomes `Subagents`, and `workflows` becomes `Workflows`. These settings belong to the `multiagent_20261001` type, which is not available on Amazon Bedrock.